Phone numbers in Zoom Phone sub accounts can be created, activated, unassigned and deleted through the APIs Create phone numbers, Activate phone numbers, Unassign a phone number, Delete a phone number and Delete unassigned phone numbers. Get ported numbers details returns details on ported numbers, and separate APIs list, update and remove peering phone numbers. The partner-built Zoom plugin in Anthropic's knowledge-work-plugins repository places each of these under Zoom's classic OAuth scope `phone:master`.